**How do I renew the MCP tunnel server cert with the setup container without triggering `init` again?**

Pass `renew-cert` as arguments. In a Docker Compose deployment of Claude Platform MCP tunnels (research preview) with programmatic access, run this from `mcp-tunnel/`:

```bash
docker compose run --rm setup renew-cert --output=dir:/data
```

Arguments given on the command line take the place of the `setup` service's `command`, which holds the `init` arguments, while the service's `entrypoint` stays as it is. What executes in the container is therefore `/setup renew-cert --output=dir:/data`. You don't have to restart anything afterwards, because the tunnel proxy polls the file set in `tls.cert_file` and reloads the certificate automatically.